**My partner and I both have Claude on Android, on different brands of phone. Shouldn't the messaging, alarm and calendar features behave identically, since it's the same app?**

Not necessarily. Some of the features that let Claude for Android work with your phone's apps may vary with the Android version you're running and with the company that made the device, so two phones can behave differently. Plans can matter too. The app integrations are supported on all Claude plans, but Health Connect access (in beta) is limited to Pro, Max and Ultra plans for US users on Android 14 or later, and Team or Enterprise members can't access the location tool at this time.